A market-research product runs long agent sessions that compile competitor reports. To chart how long each model call takes, the developer has been measuring the gaps between pieces of text. He also wants a marker wherever the conversation history was condensed.

Claude Managed Agents emits events for both needs. `span.model_request_start` signals that model inference started, and `span.model_request_end` signals that it completed, so the pair brackets a model request directly. `agent.thread_context_compacted` signals that the conversation context was compacted, which gives the timeline its marker.

These events can be read live from `GET /v1/sessions/{id}/events/stream`, or collected from the paginated list at `GET /v1/sessions/{id}/events`. Persisted events carry `id`, `type` and `processed_at`, an ISO 8601 timestamp set when the event finishes processing.